**Trimming always-loaded guidance in Claude Code**

Guidance in `CLAUDE.md` can be redundant: a local file may repeat a checked-in one, or checked-in text may say things Claude could work out from the codebase itself. Claude Code has a checkup that examines both cases. It then turns to whatever always-loaded guidance is left, which Claude offers to move into skills and nested `CLAUDE.md` files loaded on demand. To get this review, run `/doctor` at the prompt.